A newly promoted analyst wants to pitch betting against a stock, but his manager sends back any pitch that never admits how it could fail. The Trade Ideas section of the morning-note skill's template has a place for both the pitch and the weakness. The skill is part of the earnings-reviewer plugin in Anthropic's anthropics/financial-services repository, and the section, included only if there are ideas, reads:

```
- [Long/Short] [Company]: 1-2 sentence thesis + catalyst
- Risk: What would make this wrong
```

His idea would be marked short and followed by the company name, a thesis of 1-2 sentences and the catalyst. The risk line then states what would make the idea wrong. The repository's README says its agents do not make investment recommendations and that every output is staged for human sign-off.